**Pause or Remove? Shutting Down the re:Invent 2025 Coding Agent Demo**

The archived riv2025-long-horizon-coding-agent-demo repository, which Anthropic built for the AWS re:Invent 2025 demo, deploys its Claude Code Agent through an AWS CDK stack with an always-on ECS service, an EFS file system for persistent files and an ECR repository for container images. There are two ways to shut it down, and the choice depends on whether the data should survive.

**If you want to keep the data** and only stop spending on compute, do a temporary cleanup. Scale the ECS service to zero tasks:

```bash
aws ecs update-service \
  --cluster <ClusterName> \
  --service <ServiceName> \
  --desired-count 0
```

**If you want everything gone**, do a full cleanup. It deletes all data, and it has three steps. Back up EFS first if you need a copy, then destroy the stack:

```bash
aws backup start-backup-job \
  --backup-vault-name <VaultName> \
  --resource-arn <EfsArn>

cdk destroy
```

The third step is manual cleanup where needed: empty the ECR repository, and delete EFS by hand if it has a RETAIN policy.

**If the stack refuses to delete**, some resources, namely EFS and ECR, might have been retained. Remove them manually, deleting all images from ECR first, and run the destroy command again:

```bash
aws efs delete-file-system --file-system-id fs-XXXXX

aws ecr delete-repository \
  --repository-name claude-code-dev \
  --force

cdk destroy
```

Here `fs-XXXXX` stands for your file system's ID.